**Leftover credentials in the environment (Safety Cases API, Claude Platform)**

Credentials left in environment variables are part of troubleshooting flagged message reads on Claude Platform, where the Safety Cases API expects an access token for flagged messages. What to clear depends on the status. After a 401, remove an outdated token from `ANTHROPIC_AUTH_TOKEN`:

```bash
unset ANTHROPIC_AUTH_TOKEN
```

After a 403, or when all reads return 404, check two variables and clear them if they contain other credentials: `ANTHROPIC_AUTH_TOKEN` and `ANTHROPIC_API_KEY`.